**Q: Zoom seems to offer more than one way to authenticate an app, and I can't tell which fits mine. Does the Zoom plugin for Claude give a rule for picking?**

It does, and the rule turns on whether a user is involved. The OAuth environment variables reference in the partner-built Zoom plugin, in Anthropic's knowledge-work-plugins GitHub repository, advises using Server-to-Server (S2S) OAuth where user consent is not required. When your app acts on behalf of a Zoom user, it advises the Authorization Code flow instead. The choice also affects your `.env` file: the reference requires `ZOOM_ACCOUNT_ID` for S2S OAuth, where it serves the account-level token grant, and requires `ZOOM_REDIRECT_URI` for user-level OAuth, where it is the authorization code callback.